The reporting rule for an eval-driven Claude cost search is to state savings as fresh-run means and never as the favorable end of a spread. One measured frontier-hard migration gives the size of the gap. Against the same model's high effort setting, the winner read -46% on fresh-run means and -50% on the single cheapest selection pass. Against the old-model baseline, the readings were -43% and -48%. Both arms were costed from the eval harness's own token ledger. The figures to publish are -46% and -43%.